**Explicit `fallbacks` list compared with `fallbacks: "default"`**

`fallbacks`, the server-side fallback setting of the Claude Messages API, treats models without async tool support in two ways. The rules apply to any request that contains the wait tool, a running result (an async call still in progress), or a late result (a result sent afterward). With an explicit list, one unsupported model makes the request return a 400 error. With `fallbacks: "default"`, the API skips unsupported models. If no fallback model is then left for the refusal's category, the refusal stands.